The Quiz on Model Context Protocol is the seventh of 8 quizzes in the Claude Academy course "Claude with Amazon Bedrock", and its listed length is 6 minutes. It follows the MCP review lesson and precedes the lesson called Claude Code in action. The eighth and last quiz is the final assessment. The course also offers a completion badge, which appears at the end of its outline.